**Our issuer entry for self-hosted Claude Managed Agents lists several audiences. Order shouldn't matter for console login, should it?**

It does matter. The console, the webpage your self-hosted server serves for browser use, checks each sign-in token against only the first entry of `audiences` in the issuer entry.

Which audience belongs there? The console signs people in through the identity provider application that you registered for the terminal login, the login developers use from a terminal. That application's audience is therefore the one to list first in `audiences`. If another audience currently sits at the top, move the terminal-login application's audience ahead of it. The terminal login has to be part of your single sign-on setup, since the console uses its application.